A technical writer is drafting an internal FAQ for colleagues who use Claude Desktop. One question stumps him: what does Anthropic receive when the app crashes or fails to start?

In Claude Desktop on 3P (third-party deployments), these crash, error and performance reports are called essential telemetry. They include:

- error messages and stack traces
- the process that crashed
- startup failure reasons
- performance timings
- version and OS metadata

Reports carry a random install ID and the organization ID, which relates to the `deploymentOrganizationUuid` key. They can also include a few settings, such as the inference provider, and a one-way digest of a session ID. The app sends no memory dumps.

His FAQ can add that an administrator blocks these reports by setting `disableEssentialTelemetry` to `true`; its default is `false`.